When a Claude Code `Setup` hook needs a variable to be visible to the Bash commands that run later in the session, it can append an `export` line to a file that Claude Code provides. The mechanism matches what `SessionStart` hooks use, and it isn't available to hooks that run in PowerShell. The file's path arrives in the environment variable `CLAUDE_ENV_FILE`:

```bash
if [ -n "$CLAUDE_ENV_FILE" ]; then
  echo 'export DEBUG_LOG=true' >> "$CLAUDE_ENV_FILE"
fi
```